**The Create key button in my Claude Console is greyed out, and a coworker doesn't see it at all. Who fixes this?**

An organization admin does. The same applies when the Console tells you that you don't have permission to create an API key. The admin has three ways to help:

- Change your role to one that can create the key you need.
- Adjust the key creation settings on the Security page, which are **Allow creating new API keys** and **Allow creating new API keys in default workspace**.
- Create a service account key for your workload, something only organization admins can do.

Tell the admin what the key is for, since a shared or unattended workload should get a service account key.